**Opening a password-protected PDF in Python**

Reading a PDF that is locked with a password takes three steps in the example from Anthropic's PDF skill: load the file, test whether it is encrypted, and supply the password if it is. Should any step raise an exception, the handler catches it and prints a message beginning "Failed to decrypt," followed by the error. The library doing this work is pypdf, as shown in `skills/pdf/REFERENCE.md` of the anthropics/skills GitHub repository.

```python
# Handle password-protected PDFs
from pypdf import PdfReader

try:
    reader = PdfReader("encrypted.pdf")
    if reader.is_encrypted:
        reader.decrypt("password")
except Exception as e:
    print(f"Failed to decrypt: {e}")
```